**When to leave thinking settings alone**

Suppose an app built on the Claude API shows users nothing but final answers, and the team is satisfied with how good those answers are and what they cost. That app has no reason to change how thinking is configured. The default already lets a supported model such as Claude Opus 5.6 reason ahead of its reply when a request warrants it, while omitting the text of that reasoning from the response.